**I have to review what our research agent produces for leadership, and I'd like to know the layout ahead of time. What parts does a briefing from the executive-briefing skill have, and in what order?**

The executive-briefing skill in Anthropic's claude-agent-sdk-demos repository prescribes a one-page template. It opens with a header giving the topic, the date and the audience:

```
EXECUTIVE BRIEFING: [Topic]
Date: [Date] | Prepared for: [Audience]
```

Five sections follow in this order: Bottom Line, Key Findings, Implications, Recommended Actions, and Risks & Considerations. The page closes with a footer that holds a brief list of sources and a contact for questions:

```
Sources: [Brief citation list]
Contact: [Who to reach out to for questions]
```